When a campaign wraps up, or a weekly or monthly report comes due, a marketing team can have Claude assemble the key metrics, analyze trends and set out the wins and misses. Prioritized optimization recommendations are included in the same document. The command that builds it is `/performance-report`, which comes with the Marketing plugin in the Claude plugin marketplace.